An agency lead, Ibrahim, tested a Claude agent in his personal Linear workspace. Now he wants it to serve the agency's workspace instead, and perhaps a client's as well, but new installs are being turned away.

By default the bridge server in the Linear × Claude Managed Agents quickstart serves only the first workspace that installed it. The setup guide gives two ways to change that. Setting `LINEAR_ALLOWED_ORG_IDS` to a comma-separated list of organization IDs pins the choice or lets the bridge serve more than one workspace:

```
LINEAR_ALLOWED_ORG_IDS=<first-org-id>,<second-org-id>
```

The server logs the organization ID on each install, so the logs are a place to read those values. To hand the bridge to a different workspace, Ibrahim deletes `.linear-tokens.json` and installs again.